Delete project in the Compliance API (Claude Enterprise only) refuses to delete a classic project, the kind that bundles chats, while any chats remain attached. It returns 409 with this body:

```json
{
  "error": {
    "type": "invalid_request_error",
    "message": "The \"claude_proj_01KGp4eZNug9ri4kE35RSppq\" project cannot be deleted as it has chats attached to it. Delete or detach all chats, and try deleting the project again."
  }
}
```

The error type is `invalid_request_error`, and the message names the project by its ID.